The cowork-plugin-customizer skill in Anthropic's knowledge-work-plugins repository lists three kinds of company-internal knowledge MCPs for Claude to search when gathering context about an organization. Chat/Slack MCPs are searched for tool mentions, integrations and workflow discussions. Document MCPs are searched for onboarding docs, tool guides and setup instructions. Email MCPs are searched for license notifications, admin emails and setup invitations.